An hour after sending her first contribution from her own copy of a repository, Aisha sees that no automated checks have started. She wonders whether she misconfigured something.

Her pull request went to anthropics/claude-code-action, the home of Claude Code Action, and it came from a fork, which is a copy of the repository under her own GitHub account. The project's contributing guide describes this wait as normal: on a pull request from a fork, CI checks usually start only after a maintainer approves them. Aisha can therefore expect the checks to begin once a maintainer has given that approval.

She should also expect that part of the list will not run. On fork pull requests in this repository, jobs that call Claude are skipped. The guide still asks contributors to ensure that all CI checks pass and then request review from maintainers.